A solo developer would like to avoid running a server and is eyeing a pay-per-request function host for his research chat. Before committing, he wonders whether slow answers will fit.

Duration is the thing to check. In the Chat SDK × Claude Managed Agents quickstart (anthropics/claude-quickstarts), the `/api/chat` route holds its response open for the whole research turn, and a turn lasts minutes. The acknowledgment and, later, the brief both arrive on that one response. Serverless synchronous function limits are often measured in seconds, which is far shorter than a turn.

The quickstart gives him two paths. He can verify that the platform allows long streaming responses before relying on it, or he can move the turn into a queue.